About 11% fewer output tokens, with quality holding steady or improving: that is what one customer said it achieved in a Claude app. The evidence behind the number is the customer's own account as a practitioner, and it did not come from a benchmark run. The technique credited with the reduction was output-token prompting, which uses prompt wording to cut down generated text.